Giving Claude the tools of a remote MCP server through the beta MCP connector takes two pieces of information, and neither works alone. First, the Messages API needs connection details: the type `"url"`, the server URL, a name and optionally an authorization token. Those go in the `mcp_servers` array. Second, the server must appear among the request's tools, which is done with an `mcp_toolset` entry in `tools`.

```json
{
  "mcp_servers": [{"type": "url", "url": "<server URL>", "name": "<server-name>", "authorization_token": "<optional>"}],
  "tools": [{"type": "mcp_toolset", "mcp_server_name": "<server-name>"}]
}
```